The road trip planner app for Claude Managed Agents, in its claude-quickstarts version, demonstrates the same four features as the older version from claude-cookbooks. Three things changed when it moved. Setup and teardown now run through `./agents/setup.sh` with the `ant` CLI and through `./agents/teardown.sh`. Configuration comes from `.env` instead of `.env.local`, with resource IDs named `CLAUDE_*` instead of `ROADTRIP_PLANNER_*`. The directory is now called `roadtrip-planner`, with a hyphen.